**Q: Why does Claude Tag need its own login for our tools? And what if a tool doesn't do email accounts?**

Claude Tag, which is Claude working in your team's Slack channels, needs its own account in a tool before it can do a channel's shared work there. It acts as itself in the tool and doesn't borrow a teammate's access. Usually the account is an email address that Claude Tag can be invited with. Some tools that don't support email accounts offer service accounts instead, and these serve the same purpose.

Without that account, a member's own connector (a tool on their personal claude.ai account) can still serve that member's requests once they allow it, but it won't handle the channel's shared work.